**Two reasons the earlier fix is not rated**

A reliability engineer wants to know whether a defect has come back after an earlier repair. The entry gives no yes or no, and she needs to tell "nothing came before" apart from "nobody could look".

The Quality Register page in the claude-for-manufacturing plugin makes that distinction. The field `previous_fix_held` is a boolean or null, and it is null when there is no prior record or no searchable history. Under the quality register record contract, the page shows a null value as either *no prior fix on record* or *history not searchable*. Which wording appears depends on the row's `recurrence` value, copied unchanged from the NCR (nonconformance report).

In both cases the null is never read as held, so neither label tells the engineer that a fix worked.